**Q: I got "Too many attempts in a short time." while registering our token endpoint in Claude Tag. That's the connection check limit, right? Did another admin use up our checks?**

No, this is a different limit. In the **Connect an authorization server** dialog of Claude Tag's **Federated agent access**, "Too many attempts in a short time." refers to a general request limit. It can't be the connection check, because registering a token endpoint never runs that check. The similarly worded "Too many checks in a short time." is the message about running the gateway connection check too often. For the message you saw, wait the time it names and try again.